**Getting an earlier pause from a slow, long-running turn**

Some deployments end any request well before an hour has passed, yet the task given to Claude needs more time than that. The goal is for the API to pause the turn early and hand back a token, so that a following request can carry on. The control for this is the server timeout: when 60 minutes is longer than a request can run, reduce it. This works within Resumable Messages, the Claude API beta that is turned on with `"resumption": {"type": "enabled"}` and the header `resumption-2026-10-08`.